The "Custom Meeting UI (Web)" guide in the partner-built Zoom plugin for Claude names two skills for its use case, which is a custom video interface around a real Zoom meeting in a web app. The primary skill is the Meeting SDK web Component View skill at `meeting-sdk/web/component-view/SKILL.md`. Supporting auth guidance comes from the OAuth skill at `oauth/SKILL.md`. The guide says not to route the request to the Video SDK unless the user is building a non-meeting custom session product.